# Design Note: Wait, Retry, or Continue in Scheduled Runs

Scheduled tasks in Claude Desktop on third-party (3P) run saved prompts on the user's device and depend on the organization's inference provider or gateway. When something is unavailable, a run responds in one of four ways.

**It waits.** With no network connection on the device, the run holds. It also holds when the user's sign-in to a gateway, inference provider, or bootstrap server has expired, in deployments that use such sign-ins. Claude Desktop notifies the user, and runs start once the user signs in again.

**It retries.** If the provider or gateway gives no answer, or returns a server error such as 500, 503, or 529, before Claude begins responding, the app starts the run again. The ceiling is eight restarts across three to four hours, and the task's next scheduled time ends the attempts sooner. The user hears about the first failure and the final outcome. A 429 response follows a separate rule: version 20.24353.0 or later retries it up to three times, except when the error names a longer-lasting cause such as a spend limit or a daily quota. In version 20.10192.0 or later, a run whose model is overloaded first tries other models on the deployment's model list.

**It doesn't retry.** Responses of 401 or 403 are not retried, and neither is any failure that occurs after Claude has started to respond. Versions before 20.24353.0 also leave every 429 unretried.

**It continues with less.** A signed-out connector is handled differently from an expired user sign-in. The run goes ahead without that connector, and its notification reads **Reconnect** or **Couldn’t use**, followed by the connector's name.